Agent view in Claude Code changed its quit behavior in version 2.1.326, dated November 16, 2026. The case covered was pressing `←` in an empty conversation and then quitting with Ctrl+C twice, Ctrl+D twice or `/exit`. That sequence began to end the session. Before this version, the same sequence left the session running for 5 minutes.